What needs checking in a Zoom Phone integration depends on how it connects. A URI launch needs a signed-in client and a supported scheme. An API/Webhook integration needs a webhook endpoint that can be reached and an access token that is valid. Smart Embed needs a configured approved domain, with its iframe/script loaded. These per-surface checks are step 3 of the Zoom Phone 5-Minute Preflight Runbook, which the partner-built Zoom plugin for Claude includes in its phone skill for use before deep debugging.